`ClaudeError.missingCredential` is a case of `ClaudeError`, the type that the Claude for Foundation Models Swift package (beta, targeting the OS 27 betas) uses for provider errors with no matching Foundation Models `LanguageModelError`. An app can catch this case and respond by prompting for an API key. A key suits simulator iteration, but one bundled in a shipping app can be extracted, so an app shouldn't be released with one.

```swift
do {
  let response = try await session.respond(to: prompt) // LanguageModelSession
  print(response.content)
} catch ClaudeError.missingCredential {
  // Prompt for an API key.
} catch {
  // Other errors.
}
```